**Email subjects make poor labels**

A help-desk product saves each customer attachment under the email's subject line before sending it to the Claude Files API. Most uploads succeed, but `Re: broken hinge?.png` comes back with a 400 error.

The Files API checks file names in two ways, and breaking either rule yields that 400. A name must be 1–255 characters long. It also can't contain any of these: `<`, `>`, `:`, `"`, `|`, `?`, `*`, `\`, `/`, or Unicode characters 0–31.

The failing example holds both a colon and a question mark. The fix is a cleaning step that runs before the upload: replace the forbidden characters, shorten long forwarded subjects to fit within 255 characters, and supply a fallback when the result is empty. The name should be right the first time, since files can't be renamed after upload.